"It won't open the budget workbook," a new grants officer tells the help desk. A colleague's Claude finds the file without trouble, and the administrator already granted a permission whose name ends in "All".

Both people use the Microsoft 365 connector for Claude Desktop in Claude for Government, and each signs in individually. The connector uses delegated permissions, which let the application act on a member's behalf, limited to whatever that member can already do. Granting `Files.Read.All` therefore lets Claude read the files the signed-in member can open, not every file in the Microsoft tenant.

The help desk should check whether the grants officer can open the workbook in Microsoft 365 herself. If she cannot, Claude cannot reach it for her either. The agency's existing Microsoft 365 permissions, sharing rules and Conditional Access policies apply unchanged when Claude is the one asking.